# How to work with repositories in a Claude Code cloud session

These steps use the cloud session and Slack features listed in the Claude Code 2.1.282 changelog.

**1. Confirm that the Claude GitHub App is working.** Open Settings › Connectors › GitHub. The status shown there tells you whether the app is installed and reachable for your account. If it is not, follow the steps on that page to connect, install or reconnect.

**2. Attach a repository from another owner.** A running cloud session that already has a repository can take one from a different GitHub owner. If the session is working on a fork, for example, you can attach the fork's upstream. Sessions started from Slack support this too.

**3. Follow links out to a non-GitHub server.** When the session's repository is hosted on a Git server other than GitHub, open the repository menu. It has two links, "Open repository" and "Open compare page".

**4. Know what to expect in Slack.** The same changelog lists two changes under Claude Tag, the heading for Claude's Slack features. The bordered cards that Claude uses in Slack replies for plans, tables and details render wide by default, where earlier they used a narrow width. A newly connected Slack workspace also follows the current default model, instead of keeping whichever model was the default at the moment it was connected.